# Worked example: asking about revenue and churn through ChartMogul

A founder of a subscription business adds the ChartMogul plugin from the Claude marketplace. The plugin's listing says that ChartMogul's MCP (Model Context Protocol) server lets users analyze MRR, ARR, churn, retention, cohorts, subscriptions, revenue trends and customer activity using natural language, so the founder can write ordinary questions. The questions below are illustrations, and each is paired with the tools whose names match its topic; the listing does not say which tool a given question would call.

1. "How has our recurring revenue changed?" MRR and ARR are recurring-revenue measures, and the plugin includes `MRR_and_ARR` and `MRR_movements`. Its other revenue-metric tools are `ARPA`, `ASP`, `CMRR`, `CMRR_movements` and `LTV`.

2. "How much churn did we have, and which subscribers left?" Churn means lost subscribers or revenue. The tools named for it are `churn_summary` and `churned_subscribers`.

3. "Do newer groups of customers behave differently from older ones?" Groups of customers tracked together are cohorts, covered by `cohorts` and `cohorts_summary`.

4. "How many customers do we have, and what has changed among free and paid subscribers?" The matching names are `customer_count` and `free_and_paid_subscriber_movements`.

Alongside these analysis tools, the plugin includes two reference tools, `cfl_reference` and `cfl_reference_for_plan_filters`. Taken together, the four questions touch several of the subjects the listing names for natural-language analysis: MRR and ARR, churn, cohorts and subscriptions.